**Getting Cowork VM activity into an existing security console**

Code in a local Claude Cowork session runs in an isolated virtual machine on the user's computer. To have what happens in that VM show up in the security team's current console, an admin can place the organization's endpoint detection and response (EDR) sensor inside it. This option is a beta for macOS and Windows. It gives no coverage of Cowork sessions that run in the cloud.